Before a support agent can join a co-browsing session, the agent's portal needs a token that marks its holder as an agent rather than a customer. The partner-built Zoom plugin in anthropics/knowledge-work-plugins shows how in its customer support example for Zoom Cobrowse: send four fields as JSON, namely `role` set to 2 (customers use 1), a `userId` built from the prefix `"agent_"` and the current time, a `userName`, and the `caseId` being worked. Those fields go by POST to the app's `/cobrowse-token` endpoint.

```javascript
body: JSON.stringify({
  role: 2,
  userId: "agent_" + Date.now(),
  userName: getAgentName(),
  caseId: caseId
})
```